Looking up workflows and users in xTiles from a Claude chat is handled by five tools in the xTiles plugin, as shown in its Claude marketplace entry. Workflows are listed with `xtiles_list_workflows` and fetched with `xtiles_get_workflow`. On the user side, `xtiles_get_current_user` is named for the current user, `xtiles_get_user_timezone` for a user's timezone, and `xtiles_search_users` for searching among users.